An MCP server's set of tools can change while clients are connected: a new function may be added, or an existing one may be modified. The Model Context Protocol (MCP) lets the server report such a change in real time with a one-way JSON-RPC 2.0 message, and the client does not reply to it. These messages are called notifications, and they enable dynamic updates between servers and clients. Under protocol version `2026-07-28`, change notifications are opt-in, so they reach the clients that asked for them with `subscriptions/listen`.